**Q: I'm new to the admin side of Claude. How can I see, from a terminal, which remote MCP servers our company has added for everyone?**

Those servers are called Connectors, and the Claude API's List Connectors endpoint returns them, the most recently added first:

```bash
curl https://api.anthropic.com/v1/organizations/connectors \
    -H 'anthropic-version: 2026-10-21' \
    -H 'anthropic-beta: ce-connectors-2026-09-16' \
    -H "Authorization: Bearer $ANTHROPIC_API_KEY"
```

The Connectors API is in beta and is available to Claude Enterprise organizations only. It is not available to Claude Platform (Claude Console) organizations or to organizations with HIPAA readiness enabled.

For the key, use an Admin API key with the `read:connectors` or `read:org_audit` scope. A Compliance Access Key with the `read:compliance_org_data` scope also works, but that scope is accepted only while the Compliance API is enabled.